Prompt changes are not the only lever for better legal summaries from Claude. A team can also assemble its own dataset, built to match what it needs from a summary, and train the model on that data so Claude adjusts to the team's particular work. Doing so currently requires Amazon Bedrock, the only platform where the option is available. This advanced technique is known as fine-tuning.